A hard-deleted chat is one that the Compliance API can no longer retrieve. For Claude Enterprise organizations, hard deletion happens in two ways: through the Compliance API itself, or after the organization's retention window expires. Retention of chat, file, and project content lasts as long as the organization's retention policy allows. Hard deletion differs from a user's deletion in claude.ai, after which the chat is still listed with `deleted_at` populated.